**`event_data` on `platform_app_attest_authentication`**

`event_data` is an optional object holding details of the authentication attempt on a `platform_app_attest_authentication` activity, the Claude Compliance API's record (from `GET /v1/compliance/activities`) of a mobile device trying to exchange an Apple App Attest assertion for Anthropic API credentials. It has three optional fields:

- `external_client_id`: the registered external client that the device presented, e.g. "clid_01HXZ4J2N8K5P7R9T3V6W1Y4M0"
- `kid_hash`: a truncated hash of the device's attested key identifier
- `workspace_id`: the tagged ID of the workspace that the minted token is bound to